When a Zoom integration uses a Server-to-Server OAuth flow, one of the common environment variables applies specifically to it. The Zoom plugin for Claude (anthropics/knowledge-work-plugins) records this in its environment variables hub, the file that normalizes `.env` key names across Zoom products. The value comes from the Server-to-Server OAuth app credentials in Zoom Marketplace, and the key that holds it is `ZOOM_ACCOUNT_ID`.